An agent on the Claude API may need one tool's output to survive while other old tool results are removed from the prompt. With web search as that tool, the developer writes its name in a list, `["web_search"]`, and adds the list to the tool result clearing edit (`clear_tool_uses_20250919`). The option that holds these exempt names is `exclude_tools`, written as `"exclude_tools": ["web_search"]`. It is part of context editing, which is in beta.